Moving from total revenue down to earnings per share, a P&L can pass through total COGS (cost of goods sold), gross profit, operating expenses, EBITDA, EBIT, interest expense, interest income, other income/(expense), pre-tax income, income tax, net income and shares outstanding, in that sequence. In this ordering EBITDA appears after operating expenses and just above EBIT. It is the sequence used by the Step 4 income statement template in Task 2 of the initiating-coverage skill, in the equity-research plugin of Anthropic's financial-services repository.